An admin on Claude Enterprise who wants to know how the organization uses Claude can put the question to Claude itself in an ordinary chat. The reply can then be set against data from the admin's own connectors, like a CRM, for comparison. Anthropic released this capability in beta for eligible Enterprise organizations on Dec 17, 2026, under the name Smart Reports MCP.